The nightly jobs behind a weather-alert product all run under the name of an engineer who is about to change teams. His manager wants each automated job to have an identity of its own, set up and retired by script as jobs come and go.

Service accounts suit this, and the Admin API on Claude Platform manages them at `/v1/organizations/service_accounts`. In the Python SDK (releases from August 26, 2026 on), `client.beta.organization.service_accounts` offers `create`, `list` and `archive`. The script calls `create` for a new job and `archive` when one is retired.

These endpoints require an `org:admin` OAuth bearer token, which the default client reads from `ANTHROPIC_AUTH_TOKEN`; an API key is rejected. With the token in place and `ANTHROPIC_API_KEY` unset:

```python
for account in client.beta.organization.service_accounts.list():
    print(account)
```

The `ant` CLI form is `ant beta:organization:service-accounts create|list|archive`.